A partner company sent Jun, a robotics developer, an address beginning with `wss://` and a bearer token, saying it would give Claude Code access to their telemetry tools. He looked for a matching `--transport` value in `claude mcp add`, but that flag doesn't accept `ws`.

The address belongs to a remote WebSocket server for the Model Context Protocol (MCP). Claude Code takes these servers through `.mcp.json` or `claude mcp add-json`, with `"type":"ws"`:

```bash
claude mcp add-json socket-server \
  '{"type":"ws","url":"wss://mcp.example.com/socket","headers":{"Authorization":"Bearer YOUR_TOKEN"}}'
```

Authentication for WebSocket servers is header-only. Jun's fixed token goes in `headers`, as shown. If the token had to be generated at connect time, he would use `headersHelper`. A server that needs OAuth should use HTTP instead.